Programmers at a film festival want background dossiers on a dozen submitted directors. The developer has defined an agent that divides this among copies of itself, and assumes the backend must now open a separate conversation for each copy and stitch the outputs together.

That is unnecessary with Claude Managed Agents (beta). In a multiagent session the client creates one session and reads one stream, while delegated pieces run as parallel threads in the same container. With `agent` and `env` as the previously created agent and environment, the Python SDK call is:

```python
session = client.beta.sessions.create(
    agent=agent.id, environment_id=env.id, async_tools={"type": "enabled"},
    budget={"type": "limit", "max_list_cost": {"amount": "2500", "currency": "USD"}},
)
```

The call names the agent and environment, enables `async_tools`, and limits spending. The amount is in cents, so `"2500"` is a $25.00 cap, with workflow runs counted. The `managed-agents-2026-04-01` beta header is sent automatically by the SDK.